**Worked Example: From Wasted Spend to a Paused Campaign with Adspirer Retail Ads**

This hypothetical example follows a seller who advertises on Amazon Ads and uses Adspirer Retail Ads, a plugin listed in the Claude plugin marketplace on claude.com. The plugin also covers Walmart Connect. In both cases the user works from Claude, and the plugin operates through a Retail Ads MCP (Model Context Protocol) server that Adspirer hosts. Every capability below is one that the plugin's marketplace listing claims.

**Step 1: Locate the waste.** The seller asks Claude which products and which search terms are wasting ad spend. Finding both is a listed function of the plugin.

**Step 2: Research keywords.** Next, the seller asks for research on shopper keywords, which the plugin also supports, to decide what a new campaign should target.

**Step 3: Create a campaign.** With keywords chosen, the seller requests a new Sponsored Products campaign, the campaign type that the listing names. The listing states, "New campaigns are created paused," so the campaign exists at this point but is not running.

**Step 4: Adjust what already exists.** Returning to the results of Step 1, the seller asks Claude to lower a bid and change a budget. The plugin can create and optimize Sponsored Products campaigns, keywords, bids and budgets. A condition applies here: according to the listing, every spend change needs the user's approval, so a change to spending waits until the seller agrees to it.